# Lab exercise: keeping a model that doesn't support async tools

**Setup.** A Claude Messages API conversation must continue on a model without async tool support, and the request fails with `does not support async tools`. One fix is a model that supports them. This exercise keeps the model, which means converting the async calls into ordinary calls and removing the wait tool from `tools`.

The conversation, which isn't on a message thread, contains:

- a finished call to a custom `run_tests` tool, whose first result is a running result (`status: "running"`) and whose output arrived as a late result (a further result for the same call), alone in a `user` message;
- a `build_docs` call that is still running;
- one wait call with its result;
- a `tool_addition` block that references `wait`.

**Solution.**

1. End `build_docs`, either by waiting for its final result or by ending the call yourself.
2. Replace each call's first result with a single final result holding the output that Claude should keep. Omit any text that describes the call as running.
3. Delete both calls' late results. The `user` message that held only the `run_tests` output is now empty, so drop it.
4. Check the last entry of `messages`. If it is a response from Claude, append a `user` message.
5. Remove the wait tool from `tools`, along with the `tool_addition` block and any `tool_removal` block that refers to it. The old wait call and its result can stay.

**Cost.** Edits to `messages` invalidate the prompt cache from the first edited message on. Here the wait tool is removed too, so the cache is invalidated from the start. If the responses contain thinking blocks, the edits can also fail the prefix check.